A new contributor reading through the anthropics/claude-code repository wants to know what a logged analytics entry looks like in TypeScript terms, and asks a colleague which file defines it.

The colleague points him to `telemetry/types/index.d.ts` in the `mods/` folder. Claude Code's `telemetry` mod lets a built-in or official plugin record an event as a first-party analytics row, through the `log` and `mark` events of `$.telemetry`. A mod that adds a noun (a member of the engine's `$`) keeps that noun's types in one declaration file, called its noun contract, and for `telemetry` this is the file.

Opening it, he finds that it exports `Telemetry`, `TelemetryLogEntry`, `TelemetryMarkEntry` and the rest of the noun's types, each named for the noun. The same file also declares `$.telemetry` itself.